A team holding a key restricted to one linked organization can still see sign-ins, sign-outs, and certain setting changes that the Compliance API Activity Feed records once for the parent organization. The feed makes this possible by adding an entry for each linked organization that the activity applies to. History is limited: anything that happened before December 2026 has no such entry, and none is backfilled. These added entries are called copies.